**Pull request: clearer errors in our effective-settings shell script**

*Summary.* The script that fetches enforced settings from the Claude Compliance API printed "request failed" for every error. This change prints a hint that depends on the status code.

```bash
status=$(curl -sS -o settings.json -w '%{http_code}' \
  "https://api.anthropic.com/v1/compliance/organizations/$ORG_UUID/settings" \
  -H "x-api-key: $ANTHROPIC_COMPLIANCE_ACCESS_KEY" \
  -H "anthropic-version: 2026-10-21")

case "$status" in
  200) echo "saved settings.json" ;;
  403) echo "check the key for read:compliance_org_data" ;;
  404) echo "not readable: check the UUID, or endpoint access" ;;
  *)   echo "unexpected status $status" ;;
esac
```

*Input.* `ORG_UUID` names one organization per run and must be a linked organization of our parent. The parent itself is not a valid target.

*Why the 403 hint names a scope.* The endpoint requires `read:compliance_org_data` on the Compliance Access Key and returns 403 Forbidden without it. That includes a key whose only scope is the retired `read:compliance_org_settings`. Whoever holds such a key should create a new Compliance Access Key with `read:compliance_org_data`.

*Why the 404 hint is vague.* The API returns an identical 404 Not Found when the organization is unknown, when the ID is not a valid UUID, when the organization sits outside our parent's tree, and when our parent lacks access to the endpoint. The script cannot tell these apart, so it must not print "no such organization". A 404 here does not reveal whether an organization exists.

*Note for whoever is on call.* Working access to other Compliance API endpoints proves nothing about this one, which is enabled separately for each parent organization. When all requests come back 404, the next step is to contact our Anthropic representative.